Models, projects, tasks, task routing, credit balance and a Workflows setup guide each have a matching tool name in one Claude marketplace plugin: `list_models`, `list_projects`, `get_task`, `get_task_routing`, `get_credit_balance` and `get_workflows_setup_guide`. A further tool is named `whoami`. Together with separate tools for avatars, avatar knowledge documents and Model Routers, these seven make up the tool list of Runway Dev, which helps developers integrate video, image and audio generation through Runway's API.